**Migration checklist: anything hidden when going from Opus 4.8 to Opus 5?**

*Our Messages API payloads are minimal: model, max_tokens, messages. I figured swapping the model name is all there is.*

One default flips, and minimal payloads are the ones it affects. On Claude Opus 4.8 and Claude Opus 4.7, a body with no `thinking` field meant no thinking. Claude Opus 5 reads the same omission as adaptive thinking, exactly as if you had sent:

```json
"thinking": {"type": "adaptive"}
```

After the swap, your requests will run with thinking on by default. To keep the earlier no-thinking behavior on Opus 5, send `{"type": "disabled"}` explicitly, which that model accepts only at effort `high` or lower.